High sequence recovery and many refolding alternatives indicate that a binder backbone is designable and robust. Both come from redesigning the backbone N times, then reporting median identity to the design and the number of redesigns that refold. Related proxies are the ProteinMPNN/SolubleMPNN inverse-folding log-likelihood, an ESM-family language model pseudo-log-likelihood where available, and the pLDDT (prediction confidence) and RMSD (deviation from the design) of a re-predicted monomer. The model should also have helix capping residues and lack large internal cavities and buried unsatisfied polar side chains in the core. Anthropic's Binder Gauntlet skill in anthropics/life-sciences specifies these in its developability reference.